OpenAI Ads by Markifact, a Claude marketplace plugin, does its work through Markifact's OpenAI Ads (ChatGPT ads) MCP. According to the plugin's listing, that MCP builds campaigns, ad groups and ads. It also manages budgets, bids, audiences, pixels and product feeds, and it pulls performance reports. The listing attaches one condition to all of this: "Every change waits for your approval."